**Five claims about Claude Opus 4.6, checked**

**"Legacy means it no longer works."** False. Claude Opus 4.6, which came out on February 5, 2026, carries the status Active (legacy) and remains available. Anthropic does suggest that developers consider migrating to Claude Opus 5.6, the current Opus model.

**"It shuts down on February 5, 2027."** Not quite. The commitment is that retirement happens *not sooner than* February 5, 2027. The date is a lower bound.

**"Setting `budget_tokens` is the way to control its thinking."** Outdated. `budget_tokens` belongs to extended thinking, the manual mode from earlier models, and that mode is deprecated on Claude Opus 4.6. The model supports adaptive thinking, where it chooses for itself how much to think and the effort parameter steers the choice.

**"It can never produce more than 128K tokens."** True only for the synchronous Messages API. Through the Message Batches API, a beta raises the limit to 300K output tokens when the request carries the `output-300k-2026-03-24` beta header.

**"That header is special to Claude Opus 4.6."** False. Eight other models support it on the Message Batches API. In the Opus family they are Claude Opus 5.5, Claude Opus 5, Claude Opus 4.8, and Claude Opus 4.7. In the Sonnet family they are Claude Sonnet 5.5, Claude Sonnet 5, and Claude Sonnet 4.6. Claude Haiku 5.5 completes the list. Claude Opus 5.6 does not appear among them, which matters to anyone planning to migrate a batch job that depends on more than 128K output tokens.